Adopters write long, anxious messages to an animal shelter's aftercare assistant about dogs that won't settle in. The assistant's gentle manner is the point of the product, and the developer plans to swap in Claude Sonnet 5 without touching the style prompt.

A retest should come first. As with any new model, prose style in long-form writing might shift on Claude Sonnet 5, so a product that relies on a specific voice should re-evaluate its style prompts against the new baseline. The developer runs typical adopter messages through Claude Sonnet 5 and compares the replies with the intended voice.

If the product needs a warmer or more conversational voice than the replies show, this instruction asks for it:

```text
Use a warm, collaborative tone. Acknowledge the user's framing before answering.
```